**What does your identity provider expose publicly?**

The answer decides how to register it as an issuer for Claude Platform's Workload Identity Federation. A provider serving a standard OIDC discovery document on the internet needs only the default, `discovery`. One whose signing key set (JWKS) is public while discovery is missing or internal calls for `explicit_url`. When Anthropic should fetch nothing at all, choose `inline` and provide the keys yourself. The choice goes in `jwks.type`, and companion fields from one type can't be combined with another's.